Look for saved notes first, record new findings along the way, and reread them in a future conversation to carry on: that is the working rhythm of Claude 4 and later models when they have persistent files on the Claude API. The opening check of the directory happens automatically, ahead of the task itself, and the notes are kept under the `/memories` path. The behavior appears when the memory tool is enabled in the request.